The setup component of the Anthropic Helm chart for MCP tunnels (research preview on Claude Platform, chart version 2.1.0) runs as a Helm pre-install hook Job when programmatic access is used. It authenticates through Workload Identity Federation, fetches the tunnel token, generates a CA and server certificate, and registers the CA with Anthropic. Because it is a pre-install hook, `helm install` blocks until the Job completes. Once the Job succeeds, Helm deletes it automatically.